What you expect a workload's SPIFFE ID to be is enough to write a Claude API federation rule, but the expectation needs confirming. Decode a JWT-SVID (SPIFFE identity token) in the workload's context, or make a test call and read the claims on the Claude Console's Authentication events tab, then compare `sub` with the ID in the rule. This is the Workload Identity Federation procedure for an Idira Secure Workload Access setup that uses a custom SPIFFE ID template.